Revoking one install's credential should not disconnect the rest of a Claude Enterprise MCP tunnel. A team that serves a single tunnel from more than one cluster or host gets this result by giving every install of the tunnel stack a connect token of its own. Sharing adds work when an install is removed: a token that another install also uses has to be kept during the removal and then replaced on the remaining install afterward. A connect token that belongs only to the departing install can be revoked by an Owner as part of the removal.